A product manager at an online events firm is drafting a feature list for an Android app: start and end meetings, control cameras and sharing, split attendees into small groups, and offer summaries. He wants to know which parts of Zoom's toolkit his developers should study. The Zoom plugin, a partner-built Claude plugin in Anthropic's knowledge-work-plugins repository, includes an Android Reference Map that names five notable API surface areas of the Zoom Meeting SDK for Android:

- Meeting lifecycle and service controllers
- Audio/video/share controllers
- Breakout room and webinar interfaces
- AI Companion / smart summary interfaces
- Raw data helpers and delegates

His first four wishes line up with the first four areas. The fifth area, raw data helpers and delegates, was missing from his draft, so he asks the developers whether the app needs it. The map calls these areas notable, so he treats them as highlights.